**Q: Our IT lead asked me which user-access checks matter for SOX, and I only came up with passwords. What else does Anthropic's finance plugin list?**

Password policies (complexity, rotation, lockout) are one of six access controls that the plugin's audit-support skill lists under IT general controls (ITGCs), the controls over the IT environment. The other five are:

- User access provisioning, where new access requests require approval.
- User access de-provisioning, where terminated users are removed timely.
- Privileged access management, where admin/superuser access is restricted and monitored.
- Periodic access reviews, where user access is recertified on a defined schedule.
- Segregation of duties enforcement, where conflicting access is prevented.